**`description` of a global entry point tool**

The `description` of an MCP tool marked as a global entry point should be written with conversations in mind as well as direct launches. The mark lets people open an MCP App from Claude's Artifacts page without asking, but it doesn't reserve the tool for that use. Claude can also call the same tool in a conversation where the connector is turned on.